Strings such as "task_board:session123" and "financial_dashboard" each pick out exactly one stored instance of persistent application data in the email-agent demo's design. The object stored under such a string is strongly typed and matches the type declared by the state's template. In the UI State and Components Specification, part of the anthropics/claude-agent-sdk-demos repository, this unique identifier is called the state ID.